A Claude Code user with the Discord plugin might paste a bot token, ask to configure Discord, want the channel's status, or ask "who can reach me" or "how do I set this up". The plugin, found in Anthropic's claude-plugins-official repository on GitHub, has one skill meant for all of these situations. That skill stores the bot token and goes over the access policy. It is named `configure`, and users can invoke it themselves:

```
/discord:configure
```